**`inference.headers`, exported traces and `OTEL_LOGS_EXPORTER`**

`inference.headers`, exported traces and `OTEL_LOGS_EXPORTER` each trigger the same task in an upgrade of self-hosted Claude Managed Agents to 0.20.0. If your deployment has any of the three, check your headers and telemetry before the maintenance window. Skipping the check has three possible results: the server might not start, it might export its log, or it might have MCP and model calls rejected.